**Which tool-list differences leave thinking valid?**

Two requests to Claude Fable 5.1 can differ in their tool lists without invalidating earlier `thinking` blocks. One way is position: tools listed A, B, C in one request and C, A, B in the next pass, because order does not matter to the Claude API's prefix check for preserved thinking. The other involves a tool that nothing has referenced yet, which is left out of the comparison for as long as that holds, provided it carries `defer_loading: true`.